# Troubleshooting: a request diff is noisy after Claude API thinking blocks were dropped

**Symptom.** The response's `input_transformations` shows dropped thinking, and a diff of two consecutive requests, captured at the HTTP layer, lists many differences. The preserved-thinking prefix check fails a replayed `thinking` block when the conversation before it was edited, but many visible differences are not edits.

**Rule these out first:**

| Difference in the diff | Why it is not the cause |
|---|---|
| An image or document URL has a new signature or was rotated | A changed URL passes as long as it serves the same bytes. |
| Tools appear in another order | Tools are matched by name as a set, so position is irrelevant when definitions are unchanged. |
| JSON keys are reordered, or `1` became `1.0` | The check disregards both. |
| A string became a single text block with the same text | The two forms compare as equal. |
| Whitespace at the edges of a text block changed, or a whitespace-only text block came or went | The check ignores these too. |
| The history holds a mid-conversation `role: "system"` message or a cleared turn-scoped message | These pass when left in position and replayed verbatim. |

**Then test the conditions.** Confirm that the rotated URL really returns the same file. Confirm that the system messages and cleared turn-scoped messages were neither moved, reworded nor deleted.

**If the bodies match, compare the headers.** Request headers are normally outside the compared prefix. The exception is a beta that has the API inject a tool server-side, such as code execution or the web-search fallback. Sending that header on one request and not on the next changes the tool set while the body diff shows nothing.